**Admin API operations on existing API keys**

The Admin API, which lets you administer an organization programmatically, supports exactly three kinds of operation on API keys that already exist. It can read them, it can rename them, and it can change their status. Nothing beyond those three is offered for keys, and in particular a new key has to be created in the Claude Console. Auditing API keys is one of the common uses of the Admin API.